# Questions about Code Review charges under Claude Approvals

Claude Approvals is a GitHub pull request check driven by policy files such as `.claude/approvals.yml`. Its rules can read classifiers, including `claude/code_review`, `claude/diff` and custom ones.

**Which parts of a policy generate charges?**
A policy that mentions `claude/code_review` under `advisory` or inside an `if` condition can trigger a billed Code Review when the pull request opens and on each push. `claude/diff` and custom classifiers are billed for each run that calls a model. The `budget` key on a custom classifier limits a single run.

**Does taking the classifiers out stop the charges?**
Removing `claude/code_review` and all other classifiers from the policy files stops the billed runs that the policy starts. There are two side effects: the people required to approve can change, and automatic Code Reviews normally stop as well.

**Does deleting the policy files make reviews free?**
No. Deleting them or turning off Approvals ends the policy's billed runs, but Code Review goes back to running by its own settings, and those reviews are billed. Follow the shutdown order: where GitHub requires approvals, turn on dismissal of stale approvals, then stop requiring the check, turn Approvals off, and dismiss Claude's approving reviews on open pull requests.

**Why is there a dash in the Claude Code Review row?**
At **Organization settings > Usage**, under **Services**, that row can start without a limit. A dash in the limit's place means that a monthly limit gets set for you when a policy's first billed review starts. Edit it once the amount appears.

**Does every organization get that automatic limit?**
No. If Code Review was turned on before the policy existed, the row stays without a limit until an Owner sets one.